**Q: I'm setting up two keys: one for a dashboard showing plugin history, one for the job that publishes builds. They hit the same URL, so same permission?**

No. The Claude Enterprise Plugins API assigns the scope by HTTP method, even though both operations use `/v1/organizations/plugins/{plugin_id}/versions`.

| Method | What it does | Scope |
| --- | --- | --- |
| `GET` | Lists the plugin's version history | `read:plugins` |
| `POST` | Uploads a new version and returns it | `write:plugins` |

Give the dashboard's Enterprise Admin API key `read:plugins` and the publishing job's key `write:plugins`. If the publishing job also reads the plugin to confirm which version is served, that read is a `GET` request under `read:plugins`. These endpoints are not available to Claude Platform (Claude Console) organizations.